**Which fields stay un-nested in ASM output**

An absorbance reading or a volume is a measurement value, which differs from a description of the sample or a setting of the instrument. Sample fields and device settings must be wrapped in nested documents in the Allotrope Simple Model (ASM), but measured values get no such wrapper. A field like `"aspiration volume": {"value": 26, "unit": "μL"}` therefore appears beside the `measurement identifier`. The rule, from the instrument-data-to-allotrope skill's Field Classification Guide in the bio-research plugin of anthropics/knowledge-work-plugins, is to place such values directly on the measurement document.